**My manager wants a quality score per meeting summary, not "beats the old version 60% of the time". Which grader gives that in a Claude app eval?**

A model-graded pointwise rubric. It is a second Claude call that receives three things, the input, a single output and a rubric, and returns a score with a short explanation.

Two situations call for it: you want an absolute per-case number instead of a win rate, as here, or there is no baseline to compare against. It suits open-ended outputs such as summaries, explanations and drafted emails, where no single answer is correct but the quality criteria are clear enough to write down.